Anthropic's Claude Cowork maturity model assigns its five adoption levels to different places of work. Chat is everyone's Level 0. Claude Cowork is where Levels 1 through 4 happen for knowledge work, which means building things, making skills, scheduling skill bundles and creating departmental plugins. For engineering, Anthropic says that Code is where the same progression happens.